**Returning text from a Go tool handler**

*Q: I expected my tool runner handler in the Claude Go SDK to return a plain string. What am I meant to return?*

A bare string doesn't match the signature. A handler for the Anthropic Go SDK's beta tool runner, the function passed to `toolrunner.NewBetaToolFromJSONSchema`, returns an `anthropic.BetaToolResultBlockParamContentUnion` and an error. For a text result, set the union's `OfText` field to a pointer to an `anthropic.BetaTextBlockParam`, and put your string in its `Text` field:

```go
return anthropic.BetaToolResultBlockParamContentUnion{
    OfText: &anthropic.BetaTextBlockParam{
        Text: "The weather in Paris is sunny, 72°F",
    },
}, nil
```

Note the `&` before `anthropic.BetaTextBlockParam`, and the `nil` that fills the error position when the tool succeeds.